A cabinetmaker's cut-list calculator lets Claude run code to fit parts onto plywood sheets. Its developer has pasted slightly different "try again" logic into four places.

One Python function can replace them. The Claude Messages API returns `pause_turn` when its server-side tool loop reaches the iteration limit, so repeat the request with the same `tools` until the stop reason changes or a cap is hit:

```python
def handle_server_tool_conversation(client, user_query, tools, max_requests=5):
    messages = [{"role": "user", "content": user_query}]
    container_id = None

    for _ in range(max_requests):
        response = client.messages.create(
            model="claude-opus-5-6",
            max_tokens=4096,
            messages=messages,
            tools=tools,
            container=container_id,
        )
        if response.stop_reason != "pause_turn":
            return response
        messages.append({"role": "assistant", "content": response.content})
        if response.container:
            container_id = response.container.id

    return response


response = handle_server_tool_conversation(
    client,
    "Use the code execution tool to plan cuts for six shelves.",
    [{"type": "code_execution_20250825", "name": "code_execution"}],
)
```

The returned response holds only the turn's final part and can still be paused. Requests that enable Resumable Messages (beta) continue with a resumption token instead.